**Structure of the Contact Center Web 5-Minute Preflight Runbook**

The Contact Center Web 5-Minute Preflight Runbook, from the partner-built Zoom plugin in Anthropic's knowledge-work-plugins repository, has eight numbered steps:

1. Confirm Integration Surface
2. Confirm Required Credentials
3. Confirm Lifecycle Order
4. Confirm Event/State Handling
5. Confirm Cleanup + Upgrade Posture
6. Quick Probes
7. Fast Decision Tree
8. Source Checkpoints

The steps are meant to be run on a Zoom Contact Center web integration before deep debugging begins.